A data analyst is editing a rule file by hand and wants it to catch overly open file permissions however many spaces appear in the command, plus calls to either of two risky functions. He isn't sure what matching language to write in.

Patterns in the hookify plugin, from Anthropic's claude-plugins-official repository, use Python regex syntax. `\s` stands for whitespace, `\.` for a literal dot, `|` for OR as in `(foo|bar)`, and `.*` matches anything. Special characters need escaping. Example patterns:

```
rm\s+-rf          matches rm -rf /tmp
console\.log\(    matches console.log("test")
(eval|exec)\(     matches eval("code")
chmod\s+777       matches chmod 777 file.txt
```

For permissions he writes `pattern: chmod\s+777`, and for the two functions `pattern: (eval|exec)\(`, which matches `eval(` or `exec(`.